A browser agent usually gets tailored in one of two ways: you change which operations Claude is offered, or you run extra code around the operations it calls. For the beta browser toolset (Anthropic Python and TypeScript SDKs), doing the second affects the first. Wrapping calls causes the SDK to treat all members, meaning browser operations, as implemented, so anything your driver has no code for must be switched off by hand. The wrapping is done by overriding the driver's `execute` method, and the switching is done with the `configs` option passed to its constructor.